Code Review for Claude Code is set up by an admin in three steps: enable Code Review in Claude Code settings, install the GitHub App, and select the repositories to run reviews on. Once it is enabled, reviews run automatically on new pull requests (PRs), and developers need no configuration of their own.